A custom connector is the Claude app's name for an MCP server added by URL. To add one, open the Plugins page, select Add, then Add custom connector, and enter the URL, such as `https://rooms.example.com/mcp`. On Team and Enterprise plans, an Owner of the organization enters the URL in the organization settings under Connectors instead. Each person then connects once from their own list of connectors and signs in.